**Forum answer: my Wi-Fi dropped while Claude Opus 4.8 was mid-response. Do I start over?**

For ordinary text, usually not. A streamed Messages API response from Claude Opus 4.8 can be finished with capture-and-resume: keep what arrived, then ask for the rest. Opus 4.8 belongs to the Claude 4.6-and-later group, where recovery has three steps. First, save all content that reached you before the error. Second, build a new request with a user message that holds the saved content and tells Claude to carry on. Third, stream the remainder.

Step two in the Python SDK:

```python
import anthropic

client = anthropic.Anthropic()
saved_text = "..."  # what you received before the error

with client.messages.stream(
    model="claude-opus-4-8",
    max_tokens=1024,
    messages=[
        {"role": "user", "content": "Explain how tides work."},
        {"role": "user", "content": f"Your previous response was interrupted and ended with {saved_text}. Continue from where you left off."},
    ],
) as stream:
    for text in stream.text_stream:
        print(text, end="", flush=True)
```

The added message follows the sample wording `Your previous response was interrupted and ended with [previous_response]. Continue from where you left off.`, with your saved text replacing the bracketed placeholder.

Another reply suggested putting the partial text at the start of an assistant message. That approach is for Claude 4.5 and earlier, such as Claude Haiku 4.5. From Claude 4.6 on, the partial response belongs in a user message.

Check two limits before you retry. If the connection died inside a `tool_use` block or a `thinking` block, that half-finished block cannot be salvaged, and you resume from the most recent `text` block. If your request used structured outputs or strict tools, don't continue at all. Throw away the partial output and send the request again.